**`mcp_servers` and `mcp_toolset` in Claude Managed Agents**

`mcp_servers` is the field on a Claude Managed Agents agent that lists the remote MCP servers it connects to. Each entry has the type `"url"`, a `name` and a `url`:

```
mcp_servers:[{type:"url", name, url}]
```

Listing a server is half of the declaration. The agent's tools must also include an `mcp_toolset` entry whose `mcp_server_name` refers to that server. The pairing is required in both directions: no server without a toolset entry, and no toolset entry without a server. One agent may declare up to 20 MCP servers.